# How to Add an MCP Server to a Claude Code Plugin

Anthropic's plugin-dev plugin (anthropics/claude-plugins-official) contains an `mcp-integration` skill that lays out nine steps for connecting a plugin to a Model Context Protocol (MCP) server, which supplies tools from an external service.

1. Pick the server type: stdio, SSE, HTTP or ws.
2. Put the configuration in a `.mcp.json` file at the plugin root.
3. Write every file reference with `${CLAUDE_PLUGIN_ROOT}`.
4. List the required environment variables in the README.
5. Test locally with the `/mcp` command.
6. Pre-allow MCP tools in the commands that need them.
7. Handle authentication, through OAuth or tokens.
8. Test error cases, namely connection failures and auth errors.
9. Describe the MCP integration in the plugin README.

**On step 3.** The skill recommends `${CLAUDE_PLUGIN_ROOT}` for portable paths and warns against hardcoded absolute paths:

```json
"command": "${CLAUDE_PLUGIN_ROOT}/servers/db-server"
```

**On step 6.** Pre-allowing means naming tools in a command's `allowed-tools` field. The skill says to name specific tools and warns against allowing all of them with a wildcard:

```markdown
✅ allowed-tools: [
  "mcp__plugin_api_server__read_data",
  "mcp__plugin_api_server__create_item"
]

❌ allowed-tools: ["mcp__plugin_api_server__*"]
```

**On steps 5 and 8.** Testing belongs before publishing, and the skill names two tools for it. The `/mcp` command shows all servers, including those a plugin provides, while `claude --debug` produces logs of connection attempts, tool discovery, authentication flows and tool call errors. The skill also asks that connection and tool errors be handled gracefully, and it lists skipping error handling among the things not to do.